**Every month I re-explain to Claude how our board update should look and what to double-check. Is there a way to stop repeating myself?**

Use a skill. In Claude, a skill is a set of instructions for one kind of work, and a monthly board update or a Monday status deck is a typical case. You save your format and your checks once, and Claude follows them each time you ask for that work. The format covers how the artifact (the deck or doc Claude builds beside your chat) should look, and the checks cover what to verify before it goes out. To create one, describe your process in a conversation and Claude writes the skill.